**Odd question, but I noticed the Claude Financial Data Analyst lets you upload images. Can it turn a picture into a chart?**

Yes, its README points out that charts and images can be used together to get interesting results. The example it gives is using a pie chart to see what is most common inside a picture. Two listed features of Anthropic's Claude Financial Data Analyst quickstart meet in that example: images are one of the supported upload formats, alongside text or code files and regular text PDFs, and pie charts are the chart type the app uses for distribution analysis. The app is powered by Claude Haiku 4.5 and Claude Sonnet 5.5.